**Q: Our default OAuth policy returns an access token plus a refresh token, valid across all internal APIs. What has to change for agents from self-hosted Claude Managed Agents?**

Three things apply when your authorization server answers a workload authorization grant, the JWT that the self-hosted deployment signs and trades for an access token. First, the access token is a short-lived bearer token. Second, you issue no refresh token. Third, the audience is narrow: only the MCP server named in the request's `resource` parameter may accept it. A token that is valid across all your internal APIs breaks that third rule, so these grants need a different policy from your default.